An app built in November 2024 that needed a model to analyze images could not rely on the Haiku release that appeared on the Claude API on November 4 of that year, because it shipped as text-only. The model in question was Claude Haiku 3.5. Its ability to analyze images came later, with vision support added on February 24, 2025.